At startup, the game-commentary worker of a chess-training site copies its Kubernetes identity token into memory and keeps that copy for as long as the pod lives. The cluster replaces the token long before the worker stops, so the copy goes stale.

Workload Identity Federation (WIF) on a self-managed cluster does not need that copy. The `serviceAccountToken` projection writes a fresh JWT to the mount path and rotates it before `expirationSeconds` elapses. Setting `ANTHROPIC_IDENTITY_TOKEN_FILE` to that path tells the Anthropic SDK where the token lives, and the SDK reads it from disk each time it exchanges the token for an Anthropic access token. For a projection with `path: token`, the container entries are:

```yaml
env:
  - name: ANTHROPIC_IDENTITY_TOKEN_FILE
    value: /var/run/secrets/anthropic.com/token
volumeMounts:
  - name: anthropic-token
    mountPath: /var/run/secrets/anthropic.com
    readOnly: true
```

The federation rule, organization, service account and workspace ID variables are set alongside it.